Adding `cache_control` to a tool in a Claude API request sets a prompt-cache breakpoint at that tool's definition.

```json
"cache_control": { "type": "ephemeral" }
```

All tools support it, including `mcp_toolset`, which lacks `strict` and `allowed_callers`, and the wait tool, which accepts no other optional tool definition property. One condition applies: a tool with `defer_loading: true` can't carry it. On `computer_toolset_20260801` and `browser_toolset_20260801`, place it on the toolset entry and not inside the member `configs`.